Zero drops means little if the test conversations rarely sent thinking back, because the Claude API's preserved-thinking check then had few blocks to compare with the history. A team examining its harness on Claude Fable 5.2 should therefore confirm a second point: that most turns in the captured slice did replay thinking. If they did, and every block survived, the harness needs no fix. The team can close the work as a success with the conclusion "no changes recommended".